**Q: Is there one place that tells me which Claude API features work under which data retention arrangement?**

Yes. Anthropic's API and data retention page has feature eligibility tables, and they rate each listed Claude API feature against three arrangements:

- **Legacy ZDR**, short for legacy zero data retention
- **EFS ZDR**, meaning Enterprise Frontier Safeguards zero data retention, which is in beta
- **HIPAA readiness**

The features are split into the same groups that the Features overview uses, so look for a feature under the group you know it from. Every eligibility cell holds one of three values: "Yes", "Yes (qualified)" or "No". Batch processing (`/v1/messages/batches`), for example, is "No" for ZDR and "No" for HIPAA, while data residency (`inference_geo`) is "Yes" for both.